Capping every file view at 10,000 characters while letting claude-opus-5-6 edit files takes a three-key dictionary in Python. It is passed in `tools`, next to `model`, `max_tokens` and `messages`, in a call made with the Anthropic SDK.

```python
client = anthropic.Anthropic()
editor = {"type": "text_editor_20250728", "name": "str_replace_based_edit_tool", "max_characters": 10000}

response = client.messages.create(
    model="claude-opus-5-6",
    max_tokens=1024,
    tools=[editor],
    messages=[{"role": "user", "content": "There's a syntax error in my primes.py file. Can you help me fix it?"}],
)
```

The dictionary defines the text editor tool. Its cap, `max_characters`, works only with `text_editor_20250728` and later, and the application's `view` handler does the truncating.